**`IZoomVideoSDKDelegate`**

`IZoomVideoSDKDelegate` is the callback interface of the Zoom Video SDK for Windows. It declares 70+ pure virtual methods, and a class implementing it must define every one, even when the body is empty. Because the interface changes between SDK versions, the complete list should be read from `zoom_video_sdk_delegate_interface.h` in the version being used.

```cpp
// Required even if you don't use them
void onProxyDetectComplete() override {}
void onUserWhiteboardShareStatusChanged(IZoomVideoSDKUser*, IZoomVideoSDKWhiteboardHelper*) override {}
// ... etc
```